Dana took over the front desk at a dental practice and inherited a dozen GoHighLevel automations that someone else built. She cannot tell what half of them send, she suspects one is broken, and the dentist wants a new reminder sequence by Friday.

Workflow Builder for GoHighLevel, a plugin listed in the Claude marketplace, is aimed at all three problems. According to its listing, it shows what GoHighLevel automations do in plain words, finds mistakes before customers do, and turns a simple description into a ready workflow. Each job has its own skill in the plugin: explain-automations describes existing workflows, audit-automation checks one for mistakes, and design-automation builds a new one from a description. Dana can get the plugin through the Add to Claude button on its page at claude.com/marketplace/plugins/workflow-builder-for-gohighlevel.